**The In-Client OAuth flow in the Zoom plugin**

The In-Client OAuth example in the partner-built Zoom plugin (Anthropic's `knowledge-work-plugins` repository) moves through four steps. The frontend calls `GET /api/auth/challenge` and receives `{ codeChallenge, state }`. It passes both values to `zoomSdk.authorize`, which makes Zoom show the user an "Authorize" popup. Once the user clicks "Allow", the `onAuthorized` event fires with `{ code, state }`. The frontend then sends that pair to `POST /api/auth/token` on the backend.

```javascript
const challengeResponse = await fetch('/api/auth/challenge');
const { codeChallenge, state } = await challengeResponse.json();

await zoomSdk.authorize({ codeChallenge, state });
```